Guidance that matches the exact version of your server arrives together with the software. If you operate Claude Managed Agents in your own cloud account or on-premise data center, look in the archive of the release that you installed. Each such archive of self-hosted Claude Managed Agents includes an operator guide written for that version, and its file name is `operator-guide.md`.